**Evaluating a security vendor's claims about Inference hooks**

A vendor offered to run the AI security server for a Claude Enterprise organization's Inference hooks, which hold content for the server's allow or deny verdict before Claude processes it. Each claim from the proposal is followed by the evaluator's finding.

*"The pilot runs through a tunnel service."* Not workable. Reverse-tunnel hosts such as ngrok are blocked by Anthropic's network policy, and tests shouldn't go through one. The server belongs on a domain you control.

*"Identify your tenant with a custom header named `X-Anthropic-Tenant` or `tenant_id`."* Both names break the rules. The `X-Anthropic-*` prefix is reserved, along with request-framing headers (such as `Content-*` and `Host`), proxy and cookie headers, client-address headers (such as `X-Forwarded-*`), and the `webhook-*` signature headers. Names use standard HTTP token characters with `-` rather than `_`, so `X-Tenant-Id` is the kind of name to request.

*"Moving from the pilot URL to production is a one-field edit."* Incomplete. Changing the **Endpoint URL** erases every stored custom header value, which keeps credentials from reaching a new destination. All values have to be entered again.

*"A passing **Test connection** certifies our file scanning."* Unsupported. File checks are in beta, and the test sends a prompt with no file frame (the request type that file checks use). A verdict proves that the server answered, not that it inspects file frames or accepts large request bodies.

*"With **Block the request**, no unchecked file gets through; with **Allow the request**, none is refused."* Too strong. Those failure-handling settings normally refuse or pass the file as named, but some failures can refuse a file under either one, even with file checks off. If Anthropic can't read whether the organization may use Inference hooks, a file proceeds unchecked under **Block the request**, without the organization's size limit.